**Q: Shouldn't a cost screen be neutral? I'd expect a borderline Claude tier to be a coin flip.**

The cost-plausibility screen is one-sided by design. It is the step in a Claude cost search that projects each tier's low-effort cost and decides whether the tier belongs in the model × effort grid, and its tie-breaker is fixed: when in doubt, the tier stays in. The search makes a wrong inclusion cheap, while a wrong exclusion goes unnoticed.

Whichever way a tier is ruled, write down the verdict and the basis for it in the pre-registration, the plan recorded before the search rounds begin, which also holds the quality floor.